A site reliability engineer writes an alert for Claude Code API failures and adds a rule to ignore the first few errors per request, assuming each failed try produces its own log record. His alert then almost never fires, even when developers report requests dying.

Claude Code doesn't log each try as an error. It retries failed API requests internally and emits exactly one `claude_code.api_error` OpenTelemetry event, and only after it has given up on the request. That single event is the terminal signal for the request, so his suppression rule was discarding the one record that mattered. He should remove the rule and treat every `claude_code.api_error` event as a request that Claude Code stopped trying.

If he wants to know how hard Claude Code tried, the event has an `attempt` attribute that records the number of attempts. These events reach him through the logs exporter, such as `OTEL_LOGS_EXPORTER=otlp`.